# Which Claude Code surface gained what you need in 2.1.334?

Claude Code can be reached from the terminal, VS Code, the web and Remote Control. This guide starts from a situation and points to the relevant change in version 2.1.334, released December 1, 2026.

*I have a Windows laptop with an Arm processor.* The `/desktop` command and `claude --desktop` were added for Windows on Arm in this release.

*I need a cloud job to run a single time, or on a cron schedule.* Claude Code on the web gained One-time and Custom in the frequency menu of the New scheduled task dialog. Most new tasks created by hand on claude.ai/code with no repository also became Claude Code tasks that open there, not Chat tasks.

*I want to see everything Claude edited in one place.* The VS Code extension added a changed-line count in the chat header and a "Review Session Changes" command. Both open the session's edited files in one diff tab.

*I keep many sessions in VS Code.* Each project can hold 10,000 grouped sessions, up from 1,000. The command for starting one was renamed from "New Conversation" to "New Session".

*I want Claude to know which file is open after a reload.* The VS Code extension sends that file's path with the next message right after a start or reload, with no click needed. `claudeCode.attachOpenFile` switches this off.

*I tidy up Remote Control sessions.* Archiving a working, connected session from its menu asks first, noting that the session may keep running on your computer.